# How to apply for a Claude for Teachers organization and open its seats

These steps take a US K-12 school or district from application to a working Claude for Teachers organization, which is a free Claude Enterprise organization for its educators.

**Decide who applies.** Each email domain can have only one application open at a time. Coordinate inside the district first, and pick an administrator who can accept the K-12 terms on behalf of all district staff.

**Gather four things** that the full setup requires:

- your school or district email
- a document that shows your role, such as an employee ID
- access to your domain's DNS records
- access to your identity provider

**Then work through these steps:**

1. Open claude.ai/k12districts and confirm that you're authorized.
2. Accept three agreements: the US K-12 Terms of Service, the US K-12 Public Sector Addendum, and the US K-12 Data Processing Agreement.
3. Wait for verification. Goodstack, Anthropic's partner, confirms your affiliation with the school or district. Approval arrives as an email with a link to your new organization.
4. Add the district's email domain.
5. Publish the DNS TXT record shown on the page.
6. Click Verify.

After the domain is verified, seats open and the free Claude for Teachers plan applies automatically. The identity provider access is for the next stage, in which you set up single sign-on (SSO) and automatic account creation. If the application runs into problems, contact Support.